`read:compliance_user_data` is the scope that lets a Compliance Access Key read content through Anthropic's Compliance API. A single key with it retrieves message bodies and file contents from the chat, message, and file endpoints, and transcripts from both the local session endpoints (sessions on users' machines) and the remote session endpoints (sessions in the cloud). All of these serve Claude Enterprise content only. Claude Console workloads, and Claude API workloads authenticated with an API key, expose no prompt text or model responses through the Compliance API, except for a flagged message that the Safety Cases API returns.